A travel-planning chat app keeps its conversations on the Claude API's servers and sends only the new messages each turn. One user's question gets declined, and the developer wonders whether to send the next message as if nothing happened.

The app uses message threads, a beta feature (header `message-threads-2026-08-12`) in which a create request stores a conversation and continue requests add to it. When a response has `stop_reason: "refusal"`, do not continue that thread. The API might already hold the refused turn, and a continue request has no way to remove it.

Send a new create request instead, with `"thread": {"type": "create"}`, the conversation, `system` and `tools`, and either leave out or rephrase the turn that led to the refusal. The SDK thread helper handles this itself: it drops the refused turn, and its next turn starts a new thread.